`guest_policy` in the Claude Tag API (beta, Claude Enterprise organizations only) applies to everyone in a channel while a Slack guest is in it. It takes one of three objects:

```json
{"type": "allow"}
{"type": "restrict"}
{"type": "channel_only"}
```

Under `allow` (**Full access** in claude.ai), Claude answers. Under `restrict` (**Restrict**), it doesn't. Under `channel_only` (**Channel only**), Claude answers with only the Bundles attached to the channel itself. A request that sets `channel_only` returns `400` if the organization doesn't have that option.